**Who to ask before replacing a Google Cloud Storage bucket**

Planning to swap the bucket that your workspaces use with Enterprise Frontier Safeguards (EFS), a beta feature? The number of buckets is limited by Anthropic, so an organization whose customer-owned storage is on Google Cloud Storage shouldn't begin the move alone. The people to talk to first are your Anthropic account team.